# Worked Example: A Bakery Changes Its Hours

Suppose a bakery owner has added Windsor.ai for Social Media, a connector from the Claude marketplace, and has connected the shop's Google Business Profile and Facebook Page. New opening hours start in three weeks.

**Checking activity first.** The owner asks for a Google Business Profile report. The connector can report Search and Maps views, search keywords, calls, website clicks, direction requests and reviews.

**Scheduling the announcement.** Next comes a Facebook post timed for the day of the change. Three weeks is 21 days, which fits within the scheduling limit of 29 days ahead for Facebook Pages; a date five weeks away would not fit. The post could be text, a link, a photo, a video or a Reel, and images can be uploaded. If plans shift, the owner can list the scheduled posts and cancel one, and posts can be edited or deleted.

**Updating the business listing.** On the day itself, the owner asks for the hours on Google Business Profile to be changed. Hours are one of several items that the connector can update, along with details, categories, services, service areas, attributes, address and open status. It can also publish, edit or delete a post there and add or remove photos.

**Answering customers.** Questions arriving through Messenger can be answered for the Facebook Page, and reviews can be answered on Google Business Profile.

According to the connector's listing, Claude asks for confirmation of each change before it runs. The scheduled post, the new hours and every reply would each need the owner's approval.